A sales manager asks why his team needs help with something that looks like a single click: dropping people into an email cadence. The contact-actions skill in the partner-built Common Room plugin for Claude gives its own answer. It says the action itself is one step, and that the value lies in the audience, meaning who qualifies and who must be left out, and in matching the action to the signal that contacts showed. Every run ends with results per contact. One case goes through a different skill. When a rep has one to ten named contacts who should get personalized messages, the plugin's compose-outreach skill drafts the messages first and then enrolls those people. A rep writing tailored notes to six prospects would therefore be served by compose-outreach.